**Q: Isn't bringing Claude into an investment firm basically an IT project? Install the technology and everyone's job stays the same?**

Anthropic disagrees with that reading. Its guide "The AI investment firm" says that reaching the point where Claude handles the first pass on routine work is "a people and process change as much as a technology change." The technology still matters, but the guide gives equal weight to changes in staff and in how work gets done. Jobs can shift too: according to the guide, employees can take on work that they used to delegate to others, as well as work they never had time for.